Before an accounting firm can book a client's Square point-of-sale activity from Claude through Numbers Game, two things must be set up. A Square account has to be connected to a company, and the firm needs a Numbers Game account with its Square connector turned on. These are the prerequisites given in the Claude marketplace listing for NumbersGame MCP Square, the plugin also known as Numbers Game – Square.